A billed refusal on Claude Platform is priced like an ordinary request. A refusal is a request that a Claude model declines, and fallback is retrying that request on another model. Neither has a charge of its own. When a refusal is billed, its cost comes from the model prices of the model that ran it. If Claude Opus 5.5 declines 20,000 uncached input tokens before any output and the refusal is billed, the charge is $0.08 at that model's $4 per million input rate. These rules apply on every platform.